**My PDF form has no fillable fields. I've converted the pages to images and worked out where everything goes. What does the research-agent demo's PDF skill have me do next?**

That takes you to Step 2 of the non-fillable workflow in FORMS.md, part of the PDF skill in the research-agent demo of the anthropics/claude-agent-sdk-demos repository. Step 2 is marked REQUIRED and has two parts. First you create a file named `fields.json` that describes the form fields and their bounding boxes, meaning the rectangles around each label and each area where data will be entered. Then you create validation images from that file, one per page, which draw those rectangles so that they can be checked by eye.